**Q: I've done program evaluation for years. How detailed is the measurement plan Claude puts in one of these Excel toolkits? I need more than a list of metrics.**

Claude Academy's tech workforce program example gives a sense of the depth. The Evaluation Framework sheet that Claude built there held 12 indicators, spanning process, outcome, impact and satisfaction measures. Every indicator came with six attributes: target, data source, collection method, frequency, responsible party and current status.

The sheet also worked as a tracking tool. Data validation dropdowns, which are cells limited to a preset list of choices, offered On Track, Needs Attention and In Progress, and the statuses were color-coded. The prompt behind it had asked for an "evaluation framework with indicators and data collection methods."